Separating file reads from smaller tool output in a Claude agent's message history can be done by size alone. Convert the result body to a string first, using `json.dumps` when it is not already one, and then check whether its length exceeds 5,000 characters. This Python version assumes `block` is a `tool_result` block:

```python
body = block.get("content", "")
if not isinstance(body, str):
    body = json.dumps(body)
is_file_read = len(body) > 5000
```

The Claude Cookbook's context engineering notebook uses this rule, a heuristic rather than an exact classification, to fill its "File-read results" and "Other tool results" buckets.